**Live feedback and result display without extra code**

Callers of the Claude Cookbook's observability agent module (notebook dated September 12, 2025, Python Claude Agent SDK) see progress and a rendered answer without writing display logic. The `send_query` function in `observability_agent/agent.py` handles this itself. Context is reset at the start of every query by `reset_activity_context()`. Activity during execution is reported in real time by `print_activity()`. The final result is rendered by `display_agent_response()`, subject to the `display_result` parameter. All three helpers come from `utils.agent_visualizer`.

```python
from observability_agent.agent import send_query

result1 = await send_query("What's the current CI status for facebook/react?")
```